# Campaign briefs in Claude Cowork: an overview

A campaign brief is the formatted document that a marketing team works from once rough strategy notes have been organized. Claude Academy's use case "Build a campaign brief" shows how to produce one in Claude Cowork in roughly 10 minutes. Strategy notes go in, and two things come out: the formatted brief and a short deck for walking the team through it at kickoff.

One place to begin is the Marketing plugin for Claude. Its scope is wider than briefs. It helps with creating content, planning campaigns and analyzing performance across marketing channels, and it also helps a team hold its brand voice consistent, keep track of competitors and report on what is working.

For a brief, the relevant plugin command is `/campaign-plan`. It comes already organized around objective, audience, message and metrics, which makes it a ready starting point. Running it generates a full campaign brief that covers six things:

- objectives
- audience
- messaging
- channel strategy
- content calendar
- success metrics

The plugin is not a requirement. In some organizations an admin manages plugins, and the Marketing plugin may not be available yet. A marketer in that position skips the plugin step and gives Claude Cowork a plain prompt that lists the sections wanted in the brief and asks for the kickoff deck. That prompt works with no plugin added.